Amazon Bedrock and Claude Models on Google Cloud (Google managed) each set their own schedules, according to the Claude changelog. For that reason, the retirement of Claude Sonnet 4.5 on the Claude API, announced in the entry dated Nov 30, 2026, does not fix the timing on those two platforms. The dates for Claude Sonnet 4.5 on Amazon Bedrock or on Google's managed offering can differ from the Claude API's.